**Q: Claude Code auto mode: who gets it, how do I turn it on, when is it worth using?**

As of April 16, 2026, auto mode in Claude Code was available in research preview for Claude Code Max users, and Shift+Tab toggled it on. In its best-practices article for Claude Opus 4.7, Anthropic says auto mode cuts cycle time on tasks where you trust the model to execute safely without frequent check-ins. That trust is the condition Anthropic attaches to using it. The company calls auto mode an especially good fit for long-running tasks where you have provided full context up front.